Inside a `web_search_result_location`, the citation object of the Claude API's web search tool, the fields follow different rules. `cited_text` contains the cited content, limited to 150 characters. That field, along with `title` and `url`, is left out of both input and output token usage. `encrypted_index` is a reference with an obligation attached: it must be passed back when the conversation has more than one turn.